**`CallToolResult` and `CreateTaskResult`: MCP client obligations**

`CallToolResult` is the standard result of a Model Context Protocol tool call, and `CreateTaskResult` is the task handle added by the Tasks extension. SEP-2663 (created 2026-04-27) says a client that has negotiated the extension MUST be prepared to handle either one in response to any supported request it issues. If `CreateTaskResult` arrives in response to an unsupported request type, the client MUST interpret it as an invalid response to that request. SEP-2663 is a historical record, with the current specification authoritative.